Will a given Claude model let a request switch thinking off? A client that works with several models can look up the answer before it sends `thinking: {type: "disabled"}`. On October 5, 2026, the Models API started to report this per model, through `GET /v1/models` for all models and `GET /v1/models/{model_id}` for one. The field that carried the answer was `capabilities.thinking.types.disabled`.